**Four meeting types compared**

Under Meeting Facilitation, the stakeholder-update skill in Anthropic's product-management plugin (knowledge-work-plugins repository) gives a purpose, a format and facilitation tips for four meeting types. The purposes and formats differ as follows.

| Meeting | Purpose | Format |
|---|---|---|
| Stand-up / daily sync | Surface blockers, coordinate work, maintain momentum | Each person shares three things |
| Sprint / iteration planning | Commit to work for the next sprint; align on priorities and scope | Review, priorities, capacity, commitment, dependencies |
| Retrospective | Reflect on what went well, what did not, and what to change | Set the stage, gather data, generate insights, decide actions, close |
| Stakeholder review / demo | Show progress, gather feedback, build alignment | Context, demo, metrics, feedback, next steps |

The stand-up alone is organized by person: each one reports what they accomplished since the last sync, what they are working on next, and what is blocking them.

Planning reviews what shipped, carried over or was cut. Its capacity step accounts for PTO (paid time off), on-call and meetings, its commitment step selects backlog items that fit capacity and priorities, and its last step flags cross-team or external dependencies.

A retrospective opens by restating the goal and creating psychological safety. The team gathers what went well, what did not and what was confusing, identifies patterns and root causes, and picks 1-3 specific improvements for the next sprint. It closes with thanks for honest feedback.

The stakeholder review ends on what is coming next and when the next review will be. The skill advises demoing the real product whenever possible, because slides are not demos.